According to Anthropic's guide "Building Effective AI Agents," AI agents are particularly valuable for scaling complex operations where the exact steps can't be predetermined. The guide gives four examples: incident response, data analysis, customer onboarding flows, and development workflows where automated testing creates feedback loops for iterative problem-solving.